`cannot downgrade` in a log means that a redeploy of an old self-hosted Claude Managed Agents release has to stop and a database backup has to be restored instead. On Kubernetes, look for it in the migration log, and wait for Helm to fail before moving to the restore. On Docker Compose, look for it after the old stack fails to start:

```bash
docker compose logs
```